An architecture studio's Ruby app uploads design briefs for Claude to read, and the lead developer is sketching an admin screen. It should add a brief, show what has been uploaded, display details for one entry, fetch files that Claude generated, and remove entries that are no longer wanted.

Each action maps to a Files API method on `client.files` in the Anthropic Ruby SDK, which needs version 1.64.0 or later and no beta header. There are five methods:

- `upload` sends a file and returns an object with an `id`.
- `list` lists files and supports `auto_paging_each` for going through the pages.
- `retrieve_metadata` fetches a file's metadata.
- `download` fetches a file that Claude generated.
- `delete` removes a file.

For the fetch button, the app picks `path` itself rather than using the file's own name:

```ruby
File.binwrite(path, client.files.download(file_id).read)
```